`us-docker.pkg.dev` is the host that Helm, cluster nodes, and Docker reach on 443 TCP when you install or upgrade the MCP tunnel stack in Claude Enterprise; your own registry mirror can stand in for it for those three. The cosign tool also connects to `us-docker.pkg.dev`, along with `tuf-repo-cdn.sigstore.dev`, both on 443 TCP, for verification ahead of an install or upgrade.